Nothing of an agent's reply shows up on a plain Claude Managed Agents event stream during generation. A developer who connects without extra options sees the model request start, waits, and then gets the whole text at once in a buffered `agent.message` event when that request completes. That timing suits a program that only needs finished messages. An interface that should display the assistant's words as the model writes them needs incremental delivery instead, and the feature that provides it is called live previews, enabled with the `event_deltas[]` query parameter on the stream request.